Marcus's podcast show-notes generator calls an older Claude model from many files. His plan is to search for the model name and edit each hit by hand, perhaps starting with only two Python files.

The `migrate` subcommand of the `claude-api` skill, which is bundled with Claude Code, moves a codebase to a newer Claude model for him. For the whole project he types:

```text
/claude-api migrate this project to the latest Claude Opus model
```

A partial migration only requires naming the scope in the prompt. His two-file trial looks like this:

```text
/claude-api migrate apps/api.py and apps/worker.py to the latest Claude Opus model
```

A directory works as a scope too:

```text
/claude-api migrate everything under src/ to the latest Claude Opus model
```